**Asking Claude aloud about email, calendar, or Slack**

To hear what arrived in Gmail, learn what is on Google Calendar ahead of a meeting, or get a thread summarized by speaking instead of typing, a user needs the relevant tool connected to Claude. Google Docs and Slack are among the other tools that can be reached this way. Some results cannot be displayed on screen during the spoken exchange, and a brief wait is possible when multiple tools run at the same time. The feature that handles these spoken requests is Claude voice mode, in beta on Claude Mobile, Claude Desktop, and the web.